Suppose a local Claude Code session connected through Remote Control is making progress, and you want to test another approach without stopping it. You can branch the conversation from your browser: at claude.ai/code, either start from an earlier message in the transcript or use the session's menu. The branch shows up as its own entry in the session list and picks up from the point you chose, and the first session keeps running. This action is called **Fork**. It works only when the computer running the session has Claude Code v2.1.277 or newer, and it fails in certain session types.